`idmp-attribute` is the attribute skill of the TDengine IDMP Plugin, which is listed in the Claude plugin marketplace. The listing gives it five jobs: reading attribute definitions and values, checking history, evaluating expressions, reserving names, and safely writing test data. It sits alongside other packaged skills such as `idmp-annotation` and `idmp-dashboard`.